A fund controller has received reconciliation reports before that said only "doesn't match." He wants to know how small a gap counts as an error, and he wants each gap explained.

The nav-tieout skill in the statement-auditor plugin of Anthropic's anthropics/financial-services repository covers both points. Claude compares each line on the LP (limited partner) statement with the value it recomputed from the fund's NAV (net asset value) pack, using a tolerance of `0.01`. For each mismatch, the skill tells Claude to note which input drives it. The skill's own example of such a note reads: "allocated P&L differs — statement used 12.40% ownership, NAV pack shows 12.38% after the Q1 transfer". A note in that form gives the controller the affected line, the input behind the difference, and both values.